Every policy proposal was unprovable on NVIDIA OpenShell 0.1.2 because the gateway and the prover disagreed about how a port is written. The gateway put both `port: 443` and `ports: [443]` on each endpoint in its policies, including the rule of a pending proposal fetched with `GetDraftPolicy`. When that draft's `candidate_effective_policy` was converted to YAML and checked against a boundary with `openshell-prover check`, the result was `unsupported`, with the message `candidate policy rule '<name>' has no unambiguous host and port`. The openshell-policy project in anthropics/claude-quickstarts lists this as issue 4 in its `ISSUES.md`.